Deduplication on `id` is a required step, not an optional one, for an integration that polls Security posture activities from Anthropic's Compliance API Activity Feed with a look-back window. Each run re-reads a fixed span of recent time, such as 4 hours, so consecutive runs overlap and return the same activities. Checking the activity `id` against those already stored prevents a second copy:

```text
for activity in page.data:
  if activity.id is not in stored_ids:
    store(activity)
    add activity.id to stored_ids
```